The Claude bill for a flat-pack furniture helper doubled in March, even though nobody added a new assembly manual that month. Its developer first suspects the cleanup script that lists and removes old manuals.

That script costs nothing. The Files API on Claude Platform stores files so that Messages API requests can refer to them by `file_id`, and its file operations (upload, list and delete) are free. The charge arises elsewhere: when a message uses a file, the file's content is billed as input tokens. A manual uploaded once and referenced in thousands of customer questions is billed through those questions, so more traffic raises the bill with no new uploads at all.

The place to look is the number of messages that reference manuals. In TypeScript, calls such as `client.files.list()` can run without charge. The Files API is not available on Amazon Bedrock or Google Vertex AI.